# `setting_sources=["project"]` in the Python Agent SDK

The `setting_sources` option of `ClaudeAgentOptions` accepts a subset of `"user"`, `"project"` and `"local"`, and of those three settings files the Python Agent SDK loads only the ones listed. With `["project"]`, it reads `.claude/settings.json` and ignores both the user settings and the local settings.

```python
import asyncio
from claude_agent_sdk import query, ClaudeAgentOptions


async def main():
    async for message in query(
        prompt="Run CI checks",
        options=ClaudeAgentOptions(setting_sources=["project"]),
    ):
        print(message)


asyncio.run(main())
```